While tidying a translation layer in her company's LLM gateway, Amara spots what looks like a duplicate: a version in the request header and a version in the request body. She plans to copy one into the other and keep a single value.

The two are different things in Claude Code's requests. The `anthropic-version` header carries the API version:

```http
anthropic-version: 2023-06-01
```

That value, `2023-06-01`, is the current one. Requests in the Amazon Bedrock format and in the format of Google Cloud's Agent Platform (formerly Vertex AI) also carry a body field named `anthropic_version`, spelled with an underscore. Its value is the provider dialect string, not the header's value.

Copying `2023-06-01` into the body field would replace the dialect string with the wrong kind of value. Amara should leave each one as Claude Code sent it.